**How do I make sure the loop keeps iterating while I'm in meetings all afternoon?**

*Chose a hands-off cadence for `/claude-api hillclimb` and want to come back to several finished rounds.*

Deal with permissions first. An unattended round can hang on a permission prompt if nobody is present to answer it. Before the first round that runs without you, Claude should show you the exact eval runner command and ask you to allow it for the session. Grant that command and nothing wider, since the allowlist entry is the loop's security boundary and anything the command executes runs under your standing approval. One stop remains by design: if a round edits a listed harness file, the runner exits 2 and waits for you to review the diff.